**What does the ZoomInfo listing in the Claude marketplace actually add to Claude?**

It brings ZoomInfo's verified B2B (business-to-business) company and professional intelligence into Claude conversations. ZoomInfo's listing sums up the purpose in four short lines: "Find prospects. Research accounts. Enrich buyers with verified B2B data. Act on intent signals." In practice, that covers locating potential customers, studying the companies a sales team is targeting, filling in records about buyers with ZoomInfo's data, and responding to signs of buying interest. The listing describes this as useful for revenue teams "from first touch to renewal," and frames the goal as knowing who to target, when to reach out, and why.